Tone and writing style on long-form text might shift with Claude Sonnet 5, as with any new model. A product that relies on a specific voice should re-evaluate its style prompts against the new baseline when migrating. Where the product voice is warmer or more conversational, this addition to the prompt requests it:

```text
Use a warm, collaborative tone. Acknowledge the user's framing before answering.
```